**GDPR, UK GDPR and rights over personal data at Anthropic**

The GDPR and the UK GDPR are examples of laws that give individuals certain rights related to their personal data. Those rights include the right to object to the processing of personal data and the right to request that it be erased or corrected. Anthropic cites these laws when explaining privacy rights requests about the training data for models such as Claude, and its Non-User Privacy Policy provides more detail. The rights are not absolute, and Anthropic may decline a request for a lawful reason.